"How fast are the tokens coming?" and "when will the reply be done?" are separate questions about a Claude API response. The first concerns the stretch that opens with the first token and closes with the last one, with thinking counted among the tokens. Its answer, in tokens per second, is output speed, or OTPS. The second concerns the wait for the completed response, and its answer is time to finish, which some developers label TTLT.